**What goes in `input_type` when I call Voyage AI's `embed()`? I'm building a help-center search and honestly just see two strings floating around.**

The value depends on which side of the search the text is on. Your help articles are the corpus being searched, so they get `input_type="document"`. The question a visitor types is the search query, so it gets `input_type="query"`. In Python with the `voyageai` package:

```python
import voyageai

vo = voyageai.Client()

articles = ["Reset your password from the login page.", "Invoices arrive monthly."]
question = "I forgot my password"

doc_embds = vo.embed(articles, model="voyage-4", input_type="document").embeddings
query_embd = vo.embed([question], model="voyage-4", input_type="query").embeddings[0]
```

Both calls use `voyage-4`, and only `input_type` and the text differ. You then compare the query vector against the document vectors to find the most relevant article.